`first_content_frame_ms`, `first_stream_post_ms`, `first_stream_post_ack_ms` and `first_stream_post_wall_ms` are four fields on the success result message of the Claude Agent SDK for TypeScript. Version 0.3.260 added them to support latency breakdowns for remote sessions. All four are optional, so a host application reading a success result should be ready for any of them to be missing.